A growth marketer at a mobile game studio celebrated a jump in sign-ups, then learned that the QA team's fake accounts and some employees were included. She wants future queries to leave those rows out every time.

The data hygiene question in the data-context-extractor skill, which belongs to Anthropic's Data Analyst plugin, collects these rules. Claude asks: "What should ALWAYS be filtered out of queries? (test data, fraud, internal users, etc.)" The skill tells Claude to listen for standard WHERE clauses that should always be included, for flag columns that mark exclusions, such as `is_test`, `is_internal` and `is_fraud`, and for specific values to exclude, such as `status = 'deleted'`. If her studio marks QA accounts and staff with flag columns, this is the point in the Bootstrap Mode interview where she or an analyst names them.